Sometimes the old and new behavior of a Model Context Protocol (MCP) extension both have to exist under the same protocol revision. Only in that case does the extension receive a new identifier, for example `io.modelcontextprotocol/my-extension-v2`. In all other cases, even a modification that causes existing implementations to fail ships under the name already in use, because breaking changes keep the extension's identifier.